**Q: Is Cursor meant only for professional engineers? And who runs it?**

A: No, it isn't limited to them. Anthropic's Problem Solvers page, which profiles founders who build on Claude, describes Cursor as an AI-native coding platform that helps both engineers and less technical builders ship quality code through agents. Michael Truell is its co-founder and CEO. He began coding at 12 and, in Anthropic's telling, "fell in love with building without barriers." Anthropic says that Cursor exists to give that same feeling to everyone who writes code.